**Onboarding a new clinic cohort**

Clinics rebuild every semester, and new students need weeks to learn procedures, tools and practice-area basics, says the README for Claude for Law School Clinics. The plugin's answer teaches the professor's uploaded handbook interactively and runs a fake intake, a practice draft and a research roadmap before any real case. A one-page card for day one lists commands, verification habits, and what Claude can and can't help with. At semester's end, the semester-handoff skill mirrors this with offboarding memos. The onboarding command is `/ramp`, and `/ramp --card` produces the card.